Hooks, subagents and plugins each have three triggers in the decision framework of claude-automation-recommender, a skill in the claude-code-setup plugin of anthropics/claude-plugins-official. Hooks suit repetitive post-edit actions (formatting, linting), protection rules (blocking sensitive file edits) and validation checks (tests, type checks). Subagents suit specialized expertise (security, performance), parallel review workflows and background quality checks. Plugins suit a need for multiple related skills, a wish for pre-packaged automation bundles, and team-wide standardization in Claude Code.